A bot run by the Claude Code Discord plugin is inactive in server channels until they are switched on one at a time; guild channels are off by default. The key for each entry is the numeric snowflake ID of the channel, so supplying the guild's ID is not the way to do it. Enabling a channel also covers its threads, which inherit the setting. Opting in is done with `/discord:access group add <channel-id>`, and `/discord:access group rm <channel-id>` reverses it.